**Raising or lowering a member's usage limits by changing seats**

On a legacy seat-based Claude Enterprise plan, a member's usage limits go up when they change from a Standard seat to a Premium seat and go down when they change the other way. The move can be made inside the seats that the plan already has. An Admin, or someone in a higher role, opens Organization settings > Members, locates the person, and picks "Premium" or "Standard" from the dropdown under Tier.